**Checklist for the day a Claude Enterprise MCP tunnel goes live**

Work through these items once setup is finished and before members depend on the tunnel to reach your MCP servers.

**Lock down the servers**
- [ ] Every MCP server requires OAuth.
- [ ] Every MCP server offers only the tools that its purpose requires.
- [ ] Network access to the proxy and to the MCP servers is restricted.

**Confirm the certificate authorities (CAs)**
- [ ] The CA fingerprint has been printed for each install of the tunnel. Stopped installs count, and so do installs that share a cluster or host.
- [ ] The fingerprints have been compared with **Certificates** on the tunnel's page in **Organization settings > Tunnels** (`https://claude.ai/admin-settings/tunnels`).
- [ ] The same comparison has a recurring slot on the calendar.

**Turn on alerts, if the Compliance API is on**
- [ ] `tunnel_certificate_added` and `tunnel_certificate_revoked` raise an alert when a CA is added or revoked.
- [ ] `tunnel_token_minted` and `tunnel_token_revoked` raise an alert when a token of either kind, connect or setup, is created or revoked.
- [ ] `tunnel_archived` raises an alert when a tunnel is archived.

The tunnel's page and the Compliance API are the two places where an added CA appears, and both records reach you through Anthropic's content delivery network (CDN). Keep the scheduled fingerprint comparison even with every alert in place, since alerts shouldn't be the only control.